# Questions and answers: configuring Claude Code after the late January 2026 releases

**Can I change the words that appear with the spinner?**
Yes. Claude Code 2.1.23 (January 29, 2026) introduced a setting named `spinnerVerbs` for customizing the spinner's verbs.

**How does Claude Code in VS Code pick the right Python interpreter?**
Version 2.1.21 (January 28, 2026) added automatic activation of the Python virtual environment, so that `python` and `pip` commands used the correct interpreter. The addition was specific to VS Code, and the `claudeCode.usePythonEnvironment` setting configured it.

**Does Claude Code keep earlier copies of my config?**
It does. Release 2.1.20 (January 27, 2026) changed config backups so that each carried a timestamp and the set was rotated. The 5 most recent were kept, with the aim of preventing data loss. Version 2.1.47 (February 18, 2026) later moved the backup files from the home directory root to `~/.claude/backups/`.

**Is `/model` queued when I run it?**
It was queued before 2.1.30 (February 3, 2026). That release changed the command to execute immediately.

**Something in my session looks wrong after a configuration change. Is there built-in help?**
The `/debug` command, also from 2.1.30, was added so that Claude could help troubleshoot the session you are currently in.

**How do I tell whether my installation includes these changes?**
Run the following command and compare the result with the version numbers above.

```bash
claude --version
```